**Q: Which incidents does Ramp's On-call Assistant get involved in, and where do responders see its work?**

On-call Assistant, Ramp's incident agent that runs on Claude Code, runs on every incident assigned to Ramp's engineers. Staff Software Engineer Austin Ray said this includes customer support tickets that require an engineer and also system-level incidents, and he added, "We're working on it."

Ramp has a Slack channel for every incident. On-call Assistant comes back into that channel with what Ray called "a really solid root cause analysis," and the incident responders interact with it there. At the time of his "Office Hours with Boris Cherny" interview with Anthropic, Ray said Ramp had had it running "since late February or March."